**Q: Memory tool on the Claude Developer Platform: how does it store things, and does anything survive after the conversation ends?**

It stores information in files, and those files do survive. The memory tool, which Anthropic introduced on September 29, 2025, is a file-based system that lets Claude store and consult information outside the context window. Claude works in a dedicated memory directory, where it has four operations available on files: create, read, update, and delete.

That directory lives in the developer's own infrastructure and persists across conversations. Something Claude writes to a file during one conversation is therefore still there for it to consult in a later one.